An infrastructure director at a large manufacturer has a standing preference for keeping major workloads in the company's own data center. His team wants Claude, and he is asking whether the models can run in their building rather than only in a remote cloud.

AWS AI Factories make that possible. They let customers run Claude on premises, meaning at the customer's own site, with access to Claude's family of models in their own data center. The infrastructure is built and operated by AWS.

That split of roles is the detail he needs for planning. The data center is his company's, while AWS builds the infrastructure and runs it. Anthropic describes Claude via AWS AI Factories as giving customers more choice in where they deploy Claude.